A Claude Enterprise organization that has RBAC groups can decide at invitation time which groups a new member will belong to. The groups are assigned at the moment the invite is accepted, and one invite can list up to 100 group IDs. Doing this requires a key with the `write:rbac_groups` scope, and other organizations cannot send a non-empty list. The Claude API field for it is the optional `rbac_group_ids` array on the beta Create Invite endpoint, `POST /v1/organizations/invites`.